For intercompany reconciliations, which compare balances between related entities, the `reconciliation` skill in Anthropic's finance plugin (anthropics/knowledge-work-plugins) lists five common causes of differences. One entity may have recorded a transaction that the other has not, which is a matter of timing. The entities may use different FX (foreign exchange) rates. An item may be misclassified between intercompany and third-party. Amounts may be disputed or payments unapplied. Period-end cut-off practices may also differ across entities.